Someone researching Claude Mythos 5.2 should look under the Fable name in the Claude Platform docs. Claude Mythos 5.2 is documented together with Claude Fable 5.2, so a single page answers what the two models can do, how the API changed for them and what their availability is. That page is "What's New in Claude Fable 5.2", at `https://platform.claude.com/docs/en/models/fable-5-2/whats-new-fable-5-2.md`.